**Q: Am I right that `SharedArrayBuffer` for a Zoom Video SDK web app is something I turn on with server headers, not in my JavaScript?**

Yes. The troubleshooting guide in the Zoom plugin for Claude lists two headers for the server to send, known by the abbreviations COOP and COEP:

```
Cross-Origin-Opener-Policy: same-origin
Cross-Origin-Embedder-Policy: require-corp
```

In JavaScript you can check whether the feature is present. The guide tests for it with `typeof` and logs a warning when it is missing:

```javascript
const sabAvailable = typeof SharedArrayBuffer === 'function';
if (!sabAvailable) {
  console.warn('SharedArrayBuffer not available - add COOP/COEP headers');
}
```

The check matters for video quality, because a missing `SharedArrayBuffer` is one of the listed reasons that video stays at 360p despite `{ hd: true }`.